Vapi, an enterprise voice agent platform, chose the model for its Composer AI agent through production experiments. The team tested Claude Opus, Sonnet and Haiku alongside models from other providers, using feature flags to split live traffic between them. It measured tool success rate, error classes and user-level outcomes. The criteria that mattered most for Composer were function-calling reliability, output consistency under tool orchestration, and latency. Cost mattered once those first three were satisfied.